Applications built on `claude-opus-5-6`, `claude-opus-5-5`, `claude-opus-5`, `claude-sonnet-5-6`, `claude-sonnet-5-5`, `claude-fable-5-2`, `claude-fable-5-1`, `claude-fable-5`, `claude-mythos-5-2` or `claude-mythos-5-1` can leave the retry of a refusal to the API, which tries a different model and sends back a single response. This works on the Claude API and on Claude Models on Google Cloud (Anthropic managed), with beta status on both. The capability is called server-side fallback, and a request opts in to the beta by sending the header value `server-side-fallback-2026-07-01`.